**Q: Our deploy script got a server error while uploading a plugin version. Can I assume nothing was saved?**

No. With the Claude Enterprise Plugins API endpoint `POST /v1/organizations/plugins/{plugin_id}/versions`, a failed request can leave a version behind. A `503` with the code `registration_pending` means the version was stored but its registration did not complete. After any other `5xx`, the version might have been stored.

Have the script record the plugin's `latest_version_id` before every upload, because you need that value to find out whether a failed upload was stored. In the Anthropic Python SDK:

```python
client = anthropic.Anthropic()

plugin = client.organization.plugins.retrieve("plugin_01Hq3vX8kZcN2mB7pR4tY9wL")
latest_before_upload = plugin.latest_version_id
```